**`/teleport` and `/tp` in a Claude Code CLI session**

Typed inside a Claude Code CLI session that is already open, `/teleport` brings up the cloud session picker, the same one that `claude --teleport` shows from the command line. `/tp` does the same thing. Either command lets you pull a cloud session into your terminal without restarting Claude Code, provided the CLI is signed in to the same claude.ai account used in the cloud session.

```
/teleport
```